User profiles with an open restriction or ban can have their Claude requests refused on two cloud platforms: Claude Models on Google Cloud (Google managed) and Amazon Bedrock. A user profile represents one end customer, and a request is tied to it by the user profile ID it carries. If you create your user profiles on Claude Platform on AWS for use on these platforms, note that those profiles don't always report restrictions or bans.